A newly appointed workspace admin at a nonprofit, Priya, wants @Claude to reach tools that live outside Slack. She is reading the admin settings and needs to know what the thing she is about to add actually is, and what kinds there are.

In the configuration model explained by the `config-guide` skill of the claude-tag-troubleshoot plugin, the term is connection: an authenticated link to an external service. The guide describes two kinds. OAuth-based connections, with Google Workspace as its example, take the admin through the provider's consent flow and store the resulting token as a credential on the chosen identity profile. MCP connections attach an MCP server to sessions, making that server's tools available in any session where the profile applies. Priya adds either kind under claude.ai → admin settings → Claude in Slack, by selecting an identity profile and opening Connections.